**Newcomer question: someone mentioned "no-change rebuilds" for an eval. What are those, and when do I run them?**

They apply when the prompt you are tuning generates something, such as a retrieval index or memory store, that the eval then scores. Run them before round 1 of a hill-climb on your Claude-powered app, that is, before the first edit. Leave the prompt exactly as it is, rebuild the baseline artifact two or three times, and score every build the same way. Since nothing in the prompt changed, the spread across those scores comes from chance rather than from an edit. That spread is the noise floor for a single prompt edit: an edit's effect has to exceed it before you can count it.